Priya runs IT for a robotics lab, and her team puts Claude's programs on the build servers by hand. An engineer opens Claude Desktop, connects to `build01` over SSH, and gets a card titled `Ask your admin to set up Claude on <host>`.

This card belongs to SSH remote sessions on devices that have `sshHostProgramsPreinstalled` on. It says one of two things. Either the host lacks Claude Code or the SSH helper, which is also called the remote server, or the host `doesn’t have the version of Claude this app needs`.

Priya first gets the missing versions from the engineer, who selects **View details** and then **Copy details**. She installs those versions on `build01`. Last, she checks that the engineer's SSH user can enter every parent folder of the installed files.